**Code review: session creation for a self-hosted Managed Agents environment**

The pull request adds Python SDK code that starts a Claude Managed Agents (beta) session in a self-hosted environment, plus setup notes for testing the same request with cURL.

```python
session = client.beta.sessions.create(
    agent=agent.id,
    environment_id=environment.id,
)
```

The setup notes say: "Export `ANTHROPIC_AUTH_TOKEN` in your shell profile. Federation tokens are the only way to create sessions."

**Comment 1: the session doesn't say which file it needs.** The description explains that each session processes one CSV from S3, yet the call records no path. File references belong in the session's `metadata` field, where the spawn script that launches the sandbox can later read them. Suggested change:

```python
session = client.beta.sessions.create(
    agent=agent.id,
    environment_id=environment.id,
    metadata={"input_file": "s3://my-bucket/data.csv"},
)
```

A commit SHA can travel the same way if a session needs a specific revision of some code. For the teammates porting this to C# or Go, the field is named `Metadata` in those SDKs.

**Comment 2: don't export the token from a profile.** When `ANTHROPIC_AUTH_TOKEN` is set, it outranks Workload Identity Federation settings. A profile export would put it in every new shell. Please change the note so that the variable is set only in the shell used for the cURL test.

**Comment 3: the last sentence of the note is wrong.** An access token obtained through Workload Identity Federation is one valid credential among several. The Claude API also accepts an API key, for instance. Reword the note so that a reader with a key knows it works.